**Q: I assume I need to put `efs-2026-10-01` into `betas` myself before the Terraform data source for listing External Storage will work. Correct?**

No, you don't need to. The `anthropic_beta_external_storages` data source in the Anthropic Terraform provider always sends `efs-2026-10-01` in the `anthropic-beta` header, whether or not you set anything.

The data source's `betas` argument is optional and takes a List of String. Its values are sent in addition to `efs-2026-10-01` and in addition to the `betas` set on the provider itself. The header's values can therefore come from three places: the one that is always sent, the provider's `betas`, and the data source's own `betas`. Set the argument only when you have further values to send.